Alerts can be built on Microsoft Purview labels seen in the Compliance API activity feed, but those labels cannot prove a file's classification, since they are read from text in the file that carries no signature. Silence is not evidence either, as some files never have their labels read and a labeled file may leave no record. Both cautions apply to the `claude_file_text_extracted` activity and its `purview_sensitivity_labels` field.